**Switching Claude Code off in the current VS Code workspace**

Sometimes the Claude Code extension should be off in the workspace you have open in VS Code, with no need to uninstall it. VS Code's Extensions view handles this, and the extension remains installed. Pick **Claude Code** in that view, then expand the dropdown attached to the **Disable** button instead of clicking the button itself. The entry to select there is **Disable (Workspace)**.